**Controlling how much reasoning comes before the reply**

A data engineer named Kwame knows that the model in Claude Code can work through a problem before it answers his questions about pipeline failures. He wants some control over how much of that happens, including an upper limit if one exists.

The step-by-step reasoning that the model performs before responding is called extended thinking, and Claude Code offers two controls for it.

The first is the effort level: higher effort gives more thinking tokens and deeper reasoning, and lower effort is faster and cheaper. It is supported on Fable models, Opus 4.6 and later, Sonnet 4.6 and later, and Haiku 5.5.

The second is `MAX_THINKING_TOKENS`, which caps the thinking tokens. That cap is for models with a fixed thinking budget, so Kwame should check which kind of model he is running before relying on it.